**Q: Lowering effort only makes Claude Sonnet 5.5 faster and cheaper, right? The agent still works through tasks the same way?**

Not quite. Effort, the setting that governs how much Claude Sonnet 5.5 thinks, also changes how the model completes agentic work. Two differences show up at the lower levels.

At `low`, the model keeps its thinking short, and it can skip verifying a change it made.

At both `low` and `medium`, on long agentic tasks, the model is more likely to stop and check in with the user before the work is complete.

So if your agent edits code without checking the result, or pauses midway through a long job to ask you something, look at the effort level you are running.